**A plugin loads, but its MCP or LSP servers are missing**

When a Claude Code plugin otherwise works but the servers from one of its MCP or LSP server files never appear, the path to that file is a possible cause. Claude Code skips a server file whose path it rejects and keeps loading the remainder of the plugin without those servers. The message that signals this case contains the words `path not read`, for example `mcp-servers path not read: ./sub/../x.json is absolute or has a ".." part`.